CLAUDE.md files, which Claude Code automatically loads into context at the start of a new conversation, are described in Anthropic's guide "Scaling agentic coding across your organization" as an ideal place for documenting repository etiquette, developer environment setup and any unexpected behaviors particular to a given project. The guide says their real power emerges when they are shared strategically across teams and organizations, creating a knowledge layer that scales AI-powered development.